To work out exactly why a Claude API request failed, a furniture store's product-description pipeline searches the error text for keywords. A more dependable field exists for some errors: the error code at `error.details.error_code`. One error `type` can cover several causes, and the code names one of them. For instance, `enforced_spend_limit_reached` marks the monthly spend cap among Messages API 429 `rate_limit_error` responses. `ErrorDetails` in the API reference holds the full list.

Only some errors have a code, and the set can grow, so the pipeline needs a fallback path:

```python
error = body["error"]  # body is the parsed JSON error response
code = error.get("details", {}).get("error_code")
if code == "enforced_spend_limit_reached":
    pause_pipeline()
else:
    handle_by_type(error["type"])
```

A missing or unrecognized code is handled by the error's `type` or HTTP status.